**What rule does Claude use to pick an image's resized dimensions?**

*I'd like to predict the exact size my image ends up at inside Claude. What are the constraints?*

Claude picks the biggest size that keeps your aspect ratio and meets two limits together. The edge limit caps the length of each side. The visual token limit caps the token cost, computed as `⌈width / 28⌉ × ⌈height / 28⌉`. Both depend on the model's resolution tier:

| Tier | Maximum edge | Visual token budget |
|---|---|---|
| Standard | 1,568 px | 1,568 tokens |
| High-resolution | 2,576 px | 4,784 tokens |

Find out which tier your Claude model belongs to before calculating. An image already within both limits keeps its size.